**The `Scan size limits in force:` line in `skills.txt`**

`Scan size limits in force:` starts the line of a diagnostic report that shows which size limits skill scanning applies on a Claude Desktop on third-party (3P) device. The line gives both limits in bytes. To read it on a device that has scanning on:

1. Go to **Help > Troubleshooting > Generate Diagnostic Report**.
2. Click **Export to file**.
3. Open `skills.txt` in the saved `.zip` file and find the line.